**Handling a failed MCP-to-Claude conversion in each SDK language**

Not everything a Model Context Protocol (MCP) server returns has a Claude API equivalent. An unsupported content type, an unsupported MIME type or a resource link can stop the Anthropic SDK's client-side MCP conversion functions. How the code detects this depends on the language. A Go program checks the returned error, which is `UnsupportedValueError`. A Java or C# program catches a thrown `AnthropicInvalidDataException`. Otherwise, as with Python's `mcp_message` or `mcp_resource_to_content`, the thrown error is `UnsupportedMCPValueError`.